A permission callback in the Python Agent SDK can do more than say yes to a tool call. It can supply a dict that replaces the tool's original input, through `updated_input`, and it can list `PermissionUpdate` objects to apply, through `updated_permissions`. Either can be left out, in which case it is `None`. Both belong to `PermissionResultAllow`, whose `behavior` field has one valid value, `"allow"`, set by default.

```python
async def can_use_tool(tool_name, input_data, context):
    changed = dict(input_data)  # modify this copy as needed
    return PermissionResultAllow(updated_input=changed)
```